**Q: Say the speed-to-lead skill in Anthropic's Small Business plugin puts a lead in the wrong category and I fix it. Am I going to be making that same fix every week?**

The skill is written to prevent that. When the owner overrides how an inquiry was sorted, Claude is told to record why in the stored qualification criteria. The skill's example entry:

```
Updated: 2026-08-09 — residential emergency now qualified, not out of scope.
         Ray: "they turn into commercial referrals more than I thought."
```

Its rule is "An override that happens twice is a criteria change, not an exception." At that point Claude is to update the criteria file, `qualification.md`, rather than make the owner correct the same sort every week.